Before switching anything on, the platform lead at a chip-design company on Claude Enterprise asks a developer a plain question: does the switch merely allow a script to fetch data, or does it also change what gets recorded? The developer, who is building an internal activity viewer, had treated it as a permission setting.

Enabling the Compliance API does more than open access. It starts activity recording. For Claude Enterprise organizations it also starts transcript capture for local sessions, which are sessions on users' machines.

Both effects apply to this company. Because Claude Enterprise enablement occurs at the parent organization level and cascades to every linked organization (the workload organizations beneath the parent), the developer's rollout note should tell all of those teams that activity recording and local-session transcript capture start when the Compliance API is enabled.